`read_prompt()` in the Claude Cookbook's latency guide (Python) measures how much time prompt length adds on the Claude API. It tags the system prompt with `time.time_ns()` so the prompt is new, uses no caching, and sets `max_tokens=1`, leaving only prompt reading plus a fixed overhead.

```python
system = f"(length {time.time_ns()})\n\n{MEMO_SYSTEM}\n\n=== PAID CLAIMS ===\n{paid}"
request = single_request(QUESTION, Config(model, "low"), system=system, max_tokens=1)
message, marks = timed_stream(**request)
return message.usage.input_tokens, marks["done"]
```

`single_request`, `Config`, and `timed_stream` are notebook helpers that build, configure, and time the request; `MEMO_SYSTEM`, `paid`, and `QUESTION` are prompt text. Each prompt runs three times, and the fastest run is kept to exclude busy moments.